A naming convention at a solar-panel monitoring firm requires every S3 bucket to end in `-prod`, so a deployment script appended the suffix to the command copied from the Claude Console. The test then failed with "Anthropic could not assume the verify role".

The command came from the **Connect storage** dialog, which supplies the setup file for customer-owned storage, the part of Enterprise Frontier Safeguards (beta) that keeps a workspace's Sealed Safety Data in your own Amazon S3 bucket. It must be run exactly as shown, so that the external ID and role names are right. The remedy depends on which value was altered. A changed organization ID usually means running the dialog's command again, and a changed `RoleDigest` with CloudFormation means inspecting the stack. For a changed bucket name, as here, the step is to tell your Anthropic account team.